**To confirm that a delete worked, I fetch the file or project from the Compliance API and look for a 404. Is that a sound check?**

In the new projects experience, a 404 is not proof of deletion. There are two reasons:

- **Files:** An ID from before the file's last save usually returns 404 while the file remains. If someone saved the file after you recorded its ID, that ID can fail even though nothing was deleted.
- **Projects:** The API doesn't return every project in the new projects experience, so the project or its files may still exist.

The general rule, that a 404 naming a previously known resource usually means the content is gone, has these cases among its exceptions.